**Troubleshooting: too much Claude usage has no value for a tag**

*Symptom.* A usage report grouped with `group_by[]=tags.claude_project[team]` (beta header `analytics-usage-cost-2026-08-24`) shows a large share with no `team` value. Three checks help.

**Check 1: was a project upgraded?** An upgrade gives a classic `claude_proj_` project a counterpart with a `chan_` ID. When the upgrade copies the tags, both IDs report under one value until a tag changes on either of them. When it doesn't, everything used under the `chan_` ID before a tag is set there has no value.

**Check 2: does the usage have a project at all?** Some sessions can produce usage with none assigned. Examples are a Cowork session started on claude.ai and a chat in Chat and Cowork unified, which brings Cowork's features into claude.ai chat. Group by `claude_project_id` and inspect the rows with no project.

**Check 3: are members tagging chats and sessions?** Call List Project Tag Keys with an Enterprise Admin API key that has the `read:project_tags` scope, and read `allow_on_chats_and_sessions` for `team`. A value of `true` means that members can put the tag on chats and sessions. To include those tags in the report, swap `claude_project` for `claude_apps`:

```
group_by[]=tags.claude_apps[team]
```

To select one value, or only the usage with no value, use a filter:

```
tags[claude_apps][team][]=search
tags[claude_apps][team][]=
```

The group-by form begins with `tags.`, and the filter form begins with `tags[`. Filter keys and values travel in the URL and can show up in request logs. Grouping keeps `search` out of the URL, although the key `team` is still there.